A knitting-pattern library requests `openid email` when people sign in with Claude (beta), and the token response contains nothing for getting a new ID token later. The developer wants a refresh token, which lets the app obtain a new ID token without sending the user back to Claude.

Two changes are needed. First, open the app's **Permissions** tab and turn on **Offline access**. Second, add `offline_access` to `scope` in the authorization request, the first step of the flow:

```python
"scope": "openid email offline_access",
```

Users will see a difference. The approval page now asks them to let the app keep this access without signing in again. After approval, the response to the code exchange adds a `refresh_token`, which the app stores with the user's `sub` in place of any earlier one.